Starting from a clean slate is the habit of an engineer at a wind farm operator, whose turbine-maintenance assistant had its very first cluster install fail. Her plan is to delete everything the attempt left behind, stored credentials included, and try again.

For a Claude Enterprise MCP tunnel, one item has to survive the cleanup. On Helm and Argo CD, keep the `mcp-tunnel` Secret; on Docker Compose, keep the `data/` directory. Either can hold a certificate authority (CA) that is already on the tunnel, and setup keeps that CA when it runs again.

Removing the Helm release is compatible with this rule, because the command below leaves the Secret in place:

```bash
helm uninstall mcp-tunnel -n mcp-tunnel
```

That uninstall suits her case only if `helm history mcp-tunnel -n mcp-tunnel` shows nothing but a failed revision 1. She then installs the chart again. An install with another name uses that name in place of `mcp-tunnel`.